`BetaWebhookExternalKeyFailedEventData` and `BetaWebhookExternalKeyRecoveredEventData` are a pair of event data types in the Claude API's beta webhooks. The first, with type `external_key.failed`, reports an external key that stopped working. The second, with type `external_key.recovered`, reports one that works again. Both hold `type`, `external_key_id` (an ID of the form `ekey_...`), `organization_id` and the deprecated `id`. Neither has a `workspace_id` field.

```text
type: "external_key.failed"
external_key_id: string
organization_id: string
id: string
```